Claude Mythos models, like other models that need special access, can't be called by an iOS or macOS app that authenticates to the Claude API with App Attest. Relaxed safeguards are off limits to such an app as well. The restriction holds even for an organization that has this access through the Cyber Verification Program or a similar program, and the reason is that anyone can install the app. An App Attest app can still call any Claude model that is available to all customers.